**QuickDesign's default image-edit model**

Editing an image, composing a product from several references, and changing an angle or a state all go to one default model in the QuickDesign skill (the `quickdesign` plugin in anthropics/claude-plugins-community). By the skill's account that model is fast, costs about 12 credits for a 2K edit, and is the canonical step before any UGC (user-generated content) video needing a custom first-frame composition. The model is Nano Banana 2, which the page `nano-banana-2.md` identifies as Gemini 2.5 Flash Image. Its front matter begins:

```
slug: nano-banana-2
category: image_edit
provider: fal | kie
status: primary
```